A portfolio analyst checking a colleague's meeting document sees a fund value marked "approximately" and a cell reading "— pending", and asks why nobody cleaned them up. If the document came from the alts-brief skill in Anthropic's Claude for Financial Advisors plugin, they stay by design. Each `source-extract` subagent returns a filled schema block of raw figures. It does not summarize, flag or size anything against the IPS (investment policy statement) target; the main agent does that in Steps 3 and 4. A platform's part of the brief is written only from its block, or from an inline read that Claude finishes itself where the skill directs. Stated qualifiers are kept (an estimate, "approximately", a range, different as-of dates), as are `NOTHING FOUND` lines and "— pending" cells. A tool search does not count as a read.